**Month-End Closer managed-agent template**

The Month-End Closer managed-agent template is a directory, `managed-agent-cookbooks/month-end-closer`, in Anthropic's GitHub repository anthropics/financial-services. Its work covers three month-end tasks: accruals, roll-forwards and variance commentary. The template has the same source as the `month-end-closer` Cowork plugin. What the directory adds is the Managed Agent cookbook for `POST /v1/agents`, the request through which the repository's deploy script submits the agent's resolved configuration.